**My Security posture error says "accepted risk" and "reason", not "attestation" and "comment". Is it a different problem?**

*I was matching the text word for word against what a colleague saw, and it doesn't line up.*

It can be the same refusal. For an accepted risk on an automatic control or an information-only control, the Security posture page in claude.ai writes "accepted risk" where it would otherwise write "attestation", and "reason" where it would write "comment."

Exact matching is unreliable anyway, since wording and language can vary. Go by meaning and timing. The message that the page no longer shows a comment for your organization appears only after you click **Attest**. The message that a comment couldn't be loaded appears on the attestation and in the dialog box, where **Attest** cannot be clicked.